During all-day workshops, a live note-taking app sends its growing transcript to Claude Haiku 5.5 every few minutes, with the earlier portion served from the prompt cache. The developer's cost tracker reprices the entire day once the transcript gets long, and its totals look wrong.

The tracker should work request by request, because Claude Haiku 5.5's prompt-length pricing on the Claude API treats each request separately. A morning request with a 60,000-token prompt keeps the price it was billed at, whatever happens later. An afternoon request with a 120,000-token prompt is over the 100,000-token threshold and pays the higher prices, even if most of that prompt is a cache hit (content retrieved from the cache).

For each request, the tracker adds all input tokens, counting cache reads and cache writes, and compares that sum with 100,000.